CLAUDE.md is a file that gives Claude the context a new joiner would need, according to Anthropic's "The AI-native SDLC playbook." It covers conventions, commands, architecture and the mistakes the team sees most often. The agent reads it at the start of every session, the whole team maintains it, and it is updated whenever a mistake is made. Setting it up has no prerequisites; the infrastructure is a repo, Claude Code installed, and one engineer who knows the codebase well.